**Q: What does the manifest file for the Claude Office add-in contain, and how does it relate to where chats are stored?**

Anthropic's `claude-for-msft-365-install` plugin describes the manifest as a "pointer, not a container". It holds an `<Id>`, a `<Version>` and a `<SourceLocation>` URL, and it holds no data.

Office reads the manifest and opens that URL in an embedded browser, which is WKWebView on macOS and WebView2 on Windows. Ordinary web rules apply from that point. The embedded browser assigns IndexedDB, the browser database that the add-in stores into, to the page's origin, meaning its `scheme://host:port`, exactly as Chrome or Safari would. The storage is therefore found through the URL's origin, and the manifest's `<Id>` and `<Version>` play no part in the lookup.